**Decision guide: does Shopify AI Toolkit cover the task?**

Someone building on the Shopify platform can compare the job at hand with the areas that Shopify AI Toolkit says it covers. The toolkit is Shopify's own plugin, found in the claude.com plugin marketplace, and it supplies 18 development skills.

- **Looking something up.** Documentation search is among the stated areas, and so is API schema access.
- **Checking code.** The toolkit validates GraphQL code and Liquid code. Those are the two languages that its listing names for validation.
- **Building a storefront.** Hydrogen storefronts fall within its scope.
- **Working on the interface.** Polaris UI extensions are included.
- **Managing a store.** Store management is covered via CLI, that is, from the command line.
- **Getting started.** Onboarding guidance is provided for both developers and merchants.

Consider a developer who is new to Shopify, plans a Hydrogen storefront, and has written a GraphQL query that needs checking. Each part of that situation matches a listed area: onboarding guidance for the newcomer, Hydrogen coverage for the storefront, and GraphQL validation for the query. A merchant who is just starting out matches as well, since Shopify directs the plugin's onboarding guidance to merchants along with developers.

The figure of 18 refers to the total number of skills in the plugin, which is larger than the number of areas that Shopify lists for them.